clarity-cro-prioritization is one of the skills in Automations.app's Microsoft Clarity Skills plugin, available in the Claude marketplace. CRO refers to conversion optimization. The skill starts with aggregate behavioral clues from Microsoft Clarity and turns them into a conversion optimization backlog in which the items are ranked by evidence.